**Q: Pre-run checks feel like ceremony. Why not launch each round's eval and sort out problems afterwards?**

The arithmetic favors checking. When hill-climbing a Claude app against a fixed eval, the full pass spends every case, whereas each of the three gates before it spends one case at most:

- **Premise probe:** if the round changes a server-validated setting (a model parameter, a tool config, `effort`), one case confirms that it is accepted.
- **Resolved-scope printout:** the runner prints case count × reps × model × estimated cost for comparison with the approved plan.
- **Canary:** before an unattended or expensive pass, one case's errors and latency are compared with the baseline's.

A problem caught at a gate costs you that one case. The same problem discovered afterwards has already cost the whole set.